**Q: Which env vars can Claude Code hooks read?**

Hooks, the commands Claude Code runs automatically on session events, can read the standard environment variables from your shell. They also have access to Claude-specific variables, including these three:

- `CLAUDE_PROJECT_DIR` holds the project root path.
- `CLAUDE_CODE_REMOTE` is true for web environments.
- `CLAUDE_ENV_FILE` is for SessionStart hooks, which fire when a session begins or resumes, to persist variables.

A script can therefore use `CLAUDE_PROJECT_DIR` to locate the project root and check `CLAUDE_CODE_REMOTE` to tell whether it is running in a web environment.